**Switching monitoring tools without rewriting playbooks**

Priya leads a platform team that is about to replace its dashboard vendor. She worries that every instruction file her on-call assistant follows will need editing.

With Anthropic's On-Call Kit (GitHub repository anthropics/oncall-kit), a reference implementation that puts Claude in a team's incident channel, those files stay the same. The kit's skills, which are markdown instruction files that tell Claude how to do one job, refer to capabilities such as `metrics` or `pager`. They do not name vendors. A single file, `STACK.md`, is the capability-to-connection map, and it is the only file in the kit that names vendors. It binds each capability to the tool the channel actually has connected.

If Priya swaps Datadog for Grafana, the `metrics` binding in `STACK.md` is what changes, and no skill needs editing.